**"Powerful tools" and "untrusted input" defined**

Powerful tools, in Claude Managed Agents (beta) security terms, are `bash`, `write`, `edit`, `web_fetch`, `web_search`, MCP tools and custom tools that write or send data, and any tool that uses a credential. The companion term, untrusted input, means text that someone outside your team can write: webpages, search results, support tickets, emails, repository files, uploads, MCP server results, custom tool results that carry outside text, and end-user messages that you relay. The two matter together because such text can tell the agent to use a powerful tool it holds.